**Check the model before choosing a Bedrock module in Rust**

Where a model is served decides which module a Rust project uses on Amazon Bedrock. Claude Opus 5.6, like other models available on `bedrock-runtime` only, needs the Claude API Rust SDK's `bedrock` module, so copying a `bedrock_mantle` client for it is a mistake. Outside that exception, the example setup is `cargo add anthropic --features bedrock` followed by a builder that sets the region, here `us-east-1`, from `bedrock_mantle`.

```rust
use anthropic::platforms::bedrock_mantle::ClientBuilder;

// not for bedrock-runtime-only models such as Claude Opus 5.6
let client = ClientBuilder::from_env().region("us-east-1").build()?;
```